**Six modules touched, none shipped**

The brief for a food-bank inventory tool lists intake, storage, expiry alerts, pickups, volunteers and reports. The developer hands Claude the whole list and runs it over several sessions. He assumed that working piece by piece and noting progress went without saying, so the prompt mentions neither.

For multi-session agent work with current Claude models, including Claude 4.6 and later models and Claude Haiku 4.5, Anthropic recommends asking for these habits explicitly. The prompt should tell Claude to keep track of its progress, to focus on incremental work, and to efficiently complete components before moving on. Claude's latest models keep their orientation over extended sessions by advancing steadily on a few things at a time. He adds:

```text
Keep track of your progress in progress.txt. Work incrementally, and complete
each module before moving on to the next one.
```